When a member of a Team plan or a seat-based Enterprise plan uses up the included usage in the middle of work, whether in the Claude apps or in Claude Code at the terminal, the organization has a way to let that person carry on beyond the limit. The option to turn on is called extra usage.